After closing his small pottery studio, Henrik no longer uses the Claude account he set up for it. He has been deleting chats in batches, hoping to empty the account completely, yet his projects and account information are still there.

Removing conversations won't get him all the way. On Claude's consumer products, such as Claude Free and Claude Pro, data like projects and account information is kept until the user deletes it or deletes the account. To delete all data associated with a Claude account, Henrik has to delete the account itself.

That step can't be undone. Account deletion is permanent, and he won't be able to recover the account or its conversation data. If he might want the account again, the narrower option is to keep it and delete only the conversations and projects he's finished with.